A farm irrigation controller opens valves when Claude calls its watering tool. The controller fires as soon as the streamed arguments look complete, and a second code path waits for every block to close before it moves on. One evening that second path never finishes.

Both paths use the wrong signal. In a Messages API stream, a `tool_use` block can stay open, meaning that no `content_block_stop` event arrives for it. No block follows an open block, so waiting for the closing event or for later content gains nothing.

The rule is to run tool calls only when the stop reason is `tool_use`. The stop reason appears as `stop_reason` in the `delta` of a `message_delta` event, after the content blocks. The controller should collect the tool input, read `stop_reason`, and leave the valves alone for any other value.